**MCPs/Connectors, Enterprise Search, Claude in Chrome and Skills under the BAA**

MCPs/Connectors, Enterprise Search ("Ask Your Org") and Claude in Chrome are Claude Enterprise integrations that involve third-party data flows. Anthropic's Business Associate Agreement (BAA) does not cover those third-party data flows for any of the three. Skills belong to the same group of integrations with a slightly different status: they are available in Claude Enterprise but not covered under the BAA. Accepting the BAA for the organization does not change either status.